Leave the `diagnostics` object out of a Claude Messages API request and nothing is saved for cache comparison. Include it, and the API briefly keeps cryptographic hashes plus token-count estimates, filed under the response's `id` and confined to the caller's organization and workspace. That data serves only the comparison and soon expires. It is called the fingerprint, and cache diagnostics relies on it to find where a later request diverged.